Marta runs a small company that resells an AI writing assistant to dozens of business clients, and all of their traffic goes out through her own organization. She wants each request to say which client it was made for.

The User Profiles API, documented in the beta API reference on platform.claude.com, is built for this. It lets a platform register the end customers that it serves, so that each request can name who it is for. An end customer here is someone the platform works on behalf of, such as one of Marta's clients, and a user profile is the record that represents that customer. Marta registers each client under `/v1/user_profiles`, receives an ID for the client, and sends that ID on the requests she makes for them. The API also has endpoints to list, get, update and delete these profiles.